**I'm fairly new to Dynatrace. Am I right that with the Claude Code plugin I can just ask in ordinary words and get an answer about my own systems?**

Yes, that matches how the Dynatrace plugin is described in its Claude marketplace listing. The listing says you can ask in plain language and get answers "grounded in what's actually happening in your environment, not just documentation summaries." The grounding comes from the plugin connecting Claude Code to your Dynatrace environment and pulling real data, such as logs, metrics and traces, directly into the session. A plainly worded question about a production issue is therefore meant to be answered from your own environment's data.